Three cross-checks are part of the payroll-prep skill in Anthropic's Small Business plugin. The first works at the level of the whole run and flags gross pay that moved more than 10% from the prior period, naming the driver of the change. The second flags labor hours that do not reconcile to job hours, and applies when the business tracks labor to jobs. The third flags a job that has labor charged to it but no active work order.